Gabriela runs engineering at a startup on a Team plan. Each developer has built a private cloud setup for Claude Code on the web, and she spends hours working out why a task succeeds for one person and fails for another. Asking everyone in chat to use the common setup has not worked.

Claude Code 2.1.347 (December 14, 2026) added a setting for Claude Code on the web that turns off personal cloud environments. Once they are off, members can start new sessions only in environments shared with the organization.

Two conditions apply. The setting exists on Team and Enterprise plans, and it is an Owner setting, so Gabriela needs the Owner role or the help of someone who holds it. She should have a shared environment ready first, since new sessions can start nowhere else.